The decisions a student makes while collaborating with an AI stay invisible unless they are documented. An educator who wants to see them can ask for an annotated chat log or a recorded narration. AI Fluency assignments that bring decision-making into view through documentation like this are known as process-based assignments in the Teaching AI Fluency course on Claude Academy.